A small grant-finding service charges nonprofits a flat fee per search, so its developer needs a ceiling on what any one search can spend. Her agent fans out to copies of itself and sometimes starts workflow runs that read many sources in parallel. Claude Managed Agents (beta) accepts a budget when the session is created. In the Python SDK it is an argument to `client.beta.sessions.create(...)`:

```python
budget={"type": "limit", "max_list_cost": {"amount": "2500", "currency": "USD"}}
```

The `amount` is a string and counts cents. `"2500"` therefore caps the session at $25.00, and `"500"` would mean $5. Writing `"25"` with dollars in mind would set a limit of 25 cents. Workflow runs count against the same cap, so a large parallel reading job is covered by the figure she sets.